Validating a plugin marketplace from Go produces an `*anthropic.PluginMarketplaceValidationReport`, and the Anthropic Go SDK gives two routes to it. For an archive, POST /v1/organizations/plugin_marketplaces/validate_archive is wrapped by `client.Organization.PluginMarketplaces.ValidateArchive`. For a repository, POST /v1/organizations/plugin_marketplaces/validate_repository is wrapped by `client.Organization.PluginMarketplaces.ValidateRepository`. Neither call accepts a marketplace ID argument, unlike `Get` and `Update` on that resource. Below, `archiveBody` is an `anthropic.OrganizationPluginMarketplaceValidateArchiveParams` and `repoBody` is an `anthropic.OrganizationPluginMarketplaceValidateRepositoryParams`.

```go
archiveReport, err := client.Organization.PluginMarketplaces.ValidateArchive(ctx, archiveBody)
repoReport, err := client.Organization.PluginMarketplaces.ValidateRepository(ctx, repoBody)
```